**Pull request description: add EFS storage roles to our provisioning repo**

**Purpose.** This PR creates the IAM roles through which Anthropic accesses our Amazon S3 bucket for customer-owned storage, part of Enterprise Frontier Safeguards (EFS, in beta).

**Why it's needed.** We chose **Your own tooling** in the **Create in AWS** step of the Claude Console's **Connect storage** dialog. Had we run the dialog's CloudFormation stack or Terraform file, creating the bucket and key would have created the roles too, with no extra step.

**What's included.** There is one role for each ARN that the dialog lists, using the exact name in the ARN. All seven names take the form `anthropic-efs-<RoleDigest>-<ending>`, where `RoleDigest` is our setup's 20-character value. The endings are `ingest`, `read`, `maintenance`, `media-erasure`, `verify`, `transcripts` and `review`, and each role allows one kind of work.

**How the policies were produced.**

- Trust policies are complete copies from the CloudFormation template. The only edit sets the external ID to the value shown by **Your own tooling**.
- Permissions are copied from the same template, with references replaced by our values, including our region and KMS key ARN. `TranscriptsRolePolicy` and `ReviewRolePolicy` supplied the permissions for `transcripts` and `review`.

**Notes for reviewers.**

Paths under `safeguards-data/` aren't duplicates to remove. The permissions of `ingest`, `read`, `maintenance`, `media-erasure` and `verify` apply to the matching prefixes there, for example `safeguards-data/slab/`, and the bucket policy and lifecycle rules cover them as well.

Please compare each role's permissions and trust policy with the template line by line. **Test setup**, the dialog's check of our setup, reads neither one, so a pass there can't stand in for this comparison.